A marketing agency sets up a separate workspace on Claude Platform on AWS for each new client, and an administrator does it by hand. A developer is scripting the job and must decide which AWS permissions the script's role needs.

Workspace management has five IAM actions in the `aws-external-anthropic` namespace, each tied to one route:

| Action | Route |
| --- | --- |
| `CreateWorkspace` | `POST /v1/organizations/workspaces` |
| `GetWorkspace` | `GET /v1/organizations/workspaces/{id}` |
| `ListWorkspaces` | `GET /v1/organizations/workspaces` |
| `UpdateWorkspace` | `POST /v1/organizations/workspaces/{id}` |
| `ArchiveWorkspace` | `POST /v1/organizations/workspaces/{id}/archive` |

Onboarding a client calls for `CreateWorkspace`. Checking what already exists uses `ListWorkspaces`, which is account-scoped and takes `Resource: "*"`, or `GetWorkspace` for a single workspace. Later changes go through `UpdateWorkspace`, and retiring a departed client's workspace needs `ArchiveWorkspace`.